A `pending` invite is what to withdraw when offboarding a person who was invited to a Claude Enterprise organization and never joined. Looking that person up by email through the Admin API returns no member, so there is no user ID to remove. List the organization's invites, find the person's, and withdraw it. On plans with a finite seat pool, doing so frees the seat the invite held.